The developer of a customer-support assistant for a retail chain has been asked to move the product onto Claude's most capable models without Anthropic keeping prompts and responses. She opens the Claude Console and finds nothing to switch on. What she needs is Enterprise Frontier Safeguards (EFS), a beta offering that gives eligible organizations Zero Data Retention, and access comes in three steps.

1. Check the Programs page at https://platform.claude.com/settings/programs. If **Enterprise Frontier Safeguards** isn't shown there, the organization applies for it.
2. After Anthropic confirms that the organization is eligible, an Organization Admin accepts the terms on that same Programs page.
3. The team follows the EFS setup guide for its platform.

Two platforms use other routes: the Anthropic account team for Claude Models on Google Cloud (Google managed), and AWS for Amazon Bedrock.